Marisol runs IT for a state agency whose divisions each use Claude for Government as a separate organization inside one shared tenant. She has been asked to decide who on her staff should own product settings that apply to all the divisions at once, and she wants to know which part of the admin portal that job belongs to.

That job belongs on the tenant-level Config page. In Claude for Government, this page is meant for tenant administrators, the people who set and enforce product settings across every organization in their tenant. Whoever Marisol picks should therefore be a tenant administrator. That person works in the tenant view of the admin portal under **Settings > Config**, where they can set tenant-wide defaults, lock settings so organizations can't change them, and preview how a change would affect each organization.